**Q: Can I leave a feature off for our whole Claude Enterprise org and then use a custom role to give it to one pilot team?**

No, that arrangement won't work. If a feature is disabled at the organization level in Claude Enterprise, no custom role can grant access to it. The organization-level toggle, which an Owner or Primary Owner sets for the entire organization, acts as the main switch, and custom roles are the per-member switches underneath it.

To run a pilot, reverse the approach. Have an Owner or Primary Owner enable the feature for the organization, then grant it only in the custom role assigned to the pilot team's group. Custom roles only govern members set to "Custom," so people with the User, Admin, or Owner role follow those roles.